An IT administrator at a small game studio was drawing up an inventory of developer tools in April 2025. The staff used a mix of MacBooks and other computers, and one column in her spreadsheet asked where each tool kept its API key, the secret string that authenticates a user's requests.

For Claude Code, the answer depended on platform and version. Release 0.2.30, dated April 2, 2025, began storing API keys in the macOS Keychain, which is the credential store built into macOS. The change was Mac-only, so she could write "Keychain" for the MacBooks on that release but not for the studio's other machines. To fill in the rows accurately, she could ask each Mac user to run `claude --version` and report the installed version.